Picture a Claude Enterprise organization with 75 members and a script that asks for effective spend limits 20 at a time. Looping over the result in the SDK covers all 75 members, because the SDK fetches the next page whenever iteration reaches the end of the current one. The `ant` CLI pages through results in the same automatic way. The number 20 is only a page size, which is what the `limit` parameter means on Spend Limits API list calls made with these clients.